**We swapped `betaZodTool` for `betaTool()` in a refactor. Same safety, right?**

*TypeScript, Claude tool runner, eager input streaming enabled.*

No, the refactor removed a check. In the tool runner (beta), TypeScript's `betaZodTool` validates input against its Zod schema and never calls `run` on input that fails. Python's `@beta_tool` does the same when the function has typed parameters. TypeScript's `betaTool()` doesn't: it hands `run` whatever was parsed, and PHP's `BetaRunnableTool` behaves that way too.

That matters because `eager_input_streaming: true` stops the API from validating the parameter, and malformed input often parses into a truncated object without throwing. For a `betaTool()` or `BetaRunnableTool` tool, either validate the input inside `run` or leave `eager_input_streaming` off for that tool.